The Executive Summary in the guideline template of the Brand Voice plugin, which Tribe AI built for Claude Cowork, is an overview of the brand voice that runs 2-3 paragraphs. It follows the Generation Metadata block in the generated guidelines. Its content covers what makes the brand distinctive, what the brand's core personality is, and how content written for the brand should feel to the reader.